**Seeing when a tunnel's Cloudflare connector secret was shown**

The reveal of a tunnel's Cloudflare connector secret to a caller is recorded as an activity in the Claude Compliance API feed, available at `GET /v1/compliance/activities`. The record ties the event to a specific tunnel and token through the fields `tunnel_id` and `tunnel_token_id`. To fetch only these events, pass `tunnel_token_revealed` in the `activity_types[]` query parameter.